**Does the second model read everything the refusing model wrote?**

*I assumed that when a different Claude model picks up a refused turn, it gets the whole partial answer as context. I'm sending all the complete blocks back, after all.*

That assumption is too broad. Under Resumable Messages, a beta feature of the Claude API enabled with the `resumption-2026-10-08` header, the model taking over sees text from the refused output only when a tool result comes after that text. If the refused output held a paragraph, then a tool call and its result, that paragraph is visible to the new model. A closing paragraph with no tool result after it is not visible, even though you keep it in `messages`. The new model starts that text again after the `fallback` block that marks the takeover.